**`.claude/commands/` files versus same-named skills**

A Markdown file in `.claude/commands/` is the older Claude Code format for custom commands, and it still works. A skill is the newer format: a folder containing `SKILL.md`. When a command file and a skill share a name, `/name` runs the skill. With both `.claude/commands/deploy.md` and `.claude/skills/deploy/SKILL.md` present, typing `/deploy` runs the instructions in the skill's `SKILL.md` rather than those in the command file.